# Questions about the tunnel and flagged-message scopes on Claude Platform federation rules

A Workload Identity Federation rule mints an Anthropic access token for a service account, and its `oauth_scope` sets the endpoints that the token may call. Two of the five scopes cover a single API each.

**What does `workspace:manage_tunnels` allow?**
It opens the MCP tunnels API. A token with it can create tunnels, list them, get one and archive them. It can also register and archive CA certificates, and it can reveal and rotate the tunnel token.

**Why is the scope fixed when I create a rule while setting up a tunnel?**
The create-tunnel modal in the Claude Console locks the scope to `workspace:manage_tunnels` for rules created from it.

**What does `flagged_messages:read` allow?**
It grants the Safety Cases API endpoint that reads a flagged message, and the message can come from any workspace in the organization.

**Who sets up a `flagged_messages:read` rule?**
An organization admin must create it in the Claude Console, and its service account needs the `admin` organization role. Afterward, only an organization admin can edit the rule or change the signing keys of its issuer.

**Can an `org:admin` token manage rules with these two scopes?**
No. Although `org:admin` gives full Admin API access apart from a few requests, its token creates or modifies only `workspace:developer` and `workspace:inference` rules. It also cannot update an issuer behind a rule with any other scope.

**What happens if a tunnel-scoped token calls the Messages endpoint?**
Messages is outside `workspace:manage_tunnels`, so the request returns HTTP 403.